A Zoom meeting UUID that contains `/` or `//` needs extra handling before it is placed in the path of the recordings API URL. The Zoom plugin's Recording Download Pipeline guide says to run such a UUID through URL encoding twice, and its `deleteZoomRecording` function does so before building the request address:

```javascript
encodeURIComponent(encodeURIComponent(meetingUuid))
```

The result is stored as `encodedUuid` and inserted between `/v2/meetings/` and `/recordings`. The guide's code comment refers to this as double-encoding the UUID.